The **Design** and **Slides** switches in the Claude for Government admin portal let members make designs and slide decks in Claude Desktop, a beta capability that requires version 6.6395.0 or later. After an administrator turns a switch on, members get the change when they restart Claude Desktop. A switch can also be turned on for some members only, by turning the feature on for one group.